**Q: Can I pick which meeting details, like the topic or host, show up in my embedded Zoom meeting?**

You can. Zoom Meeting SDK Web Component View accepts a `customize` object in `client.init()`, and its `meetingInfo` key is an array that sets which meeting information is displayed. The Component View skill in the partner-built Zoom plugin for Claude shows these nine values:

```javascript
await client.init({
  zoomAppRoot: element,
  customize: {
    meetingInfo: [
      'topic',
      'host',
      'mn',
      'pwd',
      'telPwd',
      'invite',
      'participant',
      'dc',
      'enctype'
    ]
  }
});
```

Each entry is a string. Copy the spellings exactly as shown, including short forms like `'mn'` and `'dc'` and the capital P in `'telPwd'`.